On Docker Compose, a self-hosted Claude Managed Agents server that logs `the database has not applied` at startup is missing the migration for risk detection. Prepare the shell before fixing it: none of the `ANTHROPIC_`, `CMA_`, `SSL_CERT_`, or proxy variables may be set, and the `COMPOSE_FILE` value or `-f` options must equal the ones the stack started with. Then run `docker compose up -d`, and after it `docker compose restart cma-server`.